**What happens if my Claude scheduled task needs my approval mid-run and I'm not around?**

There are two possible outcomes. When a connector tool needs your approval during a scheduled run, the run may wait for your answer, or it may finish without that tool. A connector is what gives Claude access to a tool your team uses, such as HubSpot or Amplitude. For a Monday channel readout, this means the result could be held up or could be completed without one of its tools, so check the numbers against the reports before presenting. Scheduled tasks also have their own approval mode, and a new task may be set to act without asking. Open the task after creating it to see which mode it uses.